**I've been running multi-segment videos with the QuickDesign skill, and my understanding is that Claude shouldn't pop up a picker just to tell me a segment finished. Have I got that right?**

Yes, that matches the QuickDesign skill's confirmation rules, which ship in the quickdesign plugin of the anthropics/claude-plugins-community repository. They tell Claude not to use `AskUserQuestion`, the tool that presents a clickable set of options, for mid-flight progress updates. Their example is a message like "Seg 2 done, moving to Seg 3". The stated reason is that these updates "are status, not decisions." Nothing in such a message asks you to choose, and the skill uses `AskUserQuestion` for gates where you pick between alternatives, such as which video model to use or how segments should cut together.